**Return values of `add_expense`**

`add_expense`, the example TypeScript action in the UI state and components design of the claude-agent-sdk-demos email agent, returns `success: true`, a message and a `spending_chart` component instance to show the updated dashboard. If an error is thrown, its catch block logs through `context.log` and returns `success: false` with an error message.

```typescript
try {
  // ... update and save state
  return {
    success: true,
    message: `Added $${params.amount} expense in ${params.category}`,
    components: [{
      instanceId: `comp_${Date.now()}`,
      componentId: 'spending_chart',
      stateId
    }]
  };
} catch (error) {
  context.log('Error adding expense', { error: String(error) });
  return {
    success: false,
    message: `Failed to add expense: ${(error as Error).message}`
  };
}
```